Issuing a server certificate from a newly supplied certificate authority (CA) on a Kubernetes install of a Claude Enterprise MCP tunnel means running setup in each cluster, once `certificates.caSecret` names the new Secret. Argo CD users change `setup.skip` to `false`, perform a single full sync, and return it to `true`. Those using `helm upgrade` keep the chart version and digest from their records and add one flag, `--set setup.force=true`:

```bash
helm upgrade mcp-tunnel \
  oci://us-docker.pkg.dev/anthropic-public-registry/charts/tunnel:<chart-version>@<chart-digest> \
  -n mcp-tunnel \
  -f values.yaml \
  --set setup.force=true
```